A graduate student, Lucía, has set up an agent to buy paid data for her thesis on crop prices, but its wallet is empty. She has US dollars and no cryptocurrency, and she worries she will also have to buy ETH to cover network fees.

The fund-agent-wallet skill in the Circle Skills plugin for Claude addresses both points. It funds a Circle agent wallet with USDC, a stablecoin, through the `circle` CLI. The skill covers two top-level paths, and one suits Lucía: a fiat on-ramp, which means buying USDC with USD. On her second worry, the skill's description says that payments are gas-abstracted, so users can pay with USDC only and no ETH is required. By that description, USDC is the only asset she needs in order to pay.